The MCP Registry is the secondary place where the build-connector skill in Anthropic's Small Business plugin has Claude look for a connector, used when `ToolSearch` comes up empty. Some hosts natively expose a `SearchMcpRegistry` tool, which Claude looks for through `ToolSearch` and, if available, calls with the product name. Otherwise the skill has Claude call `WebFetch` on this address:

```
https://registry.modelcontextprotocol.io/v0.1/servers?search=<exact product name>
```

The skill's discovery file describes that endpoint as a public, no-auth API with the same underlying data.